Access Transparency delivery runs on a window of 2 business days, counted from the moment Anthropic personnel access covered content to the event's arrival in the Compliance API Activity Feed. The feed is not a real-time alerting channel. SIEM (security information and event management) alerts and scheduled exports that consume these events need a lookback window of matching length, 2 business days, so that an event that arrives late is still collected.